# Briefing: Response Shape, Provider Keys and Telemetry in a Claude for Office Bootstrap Reply

**Context.** The Claude for Office add-in can load per-user settings from a bootstrap endpoint, an HTTPS service run by the administrator. Anthropic's claude-for-msft-365-install plugin defines the reply in its `bootstrap` command.

**Envelope.** The reply is `200 OK` with `Content-Type: application/json` and the CORS header `Access-Control-Allow-Origin: https://pivot.claude.ai`. The body is a flat JSON object. No field is required, so the endpoint returns only what differs for the calling user. The add-in ignores keys it does not recognize, which lets an administrator add fields before an add-in version that reads them has shipped; they take effect once it does.

**Provider keys.** Any cloud config key from the add-in manifest, for example `gateway_url`, `gateway_token`, `aws_role_arn` or `gcp_region`, can be returned per user with the same name and meaning. One dependency applies. Returning `gateway_api_format: "vertex"` also calls for `gcp_project_id` and `gcp_region`, either in the reply or at a lower configuration layer, because both are path segments in the Vertex `:rawPredict` URL that the add-in constructs. The value `"bedrock"` needs no extras.

**Telemetry.** Three keys direct traces to an OpenTelemetry collector that the administrator operates:

```json
"otlp_endpoint": "https://otel-collector.your-domain.com",
"otlp_headers": "Authorization=Bearer <collector-token>",
"otlp_resource_attributes": "team.name=platform,deployment.environment=prod"
```

`otlp_endpoint` is a base HTTPS URL; the add-in appends `/v1/traces` and posts OTLP/HTTP, and the collector must allow CORS from the add-in origin. The other two keys use the `key1=value1,key2=value2` format. `otlp_resource_attributes` matches the standard `OTEL_RESOURCE_ATTRIBUTES` variable and is merged into the OpenTelemetry Resource on every span, for collectors that require particular attributes for routing or attribution.